**The investigation-open SKILL.md in claude-for-legal is really short. The intake detail and log templates live in a separate skill, correct?**

Correct. In the `employment-legal` plugin of Anthropic's claude-for-legal repository, that material sits in a reference skill called `internal-investigation`. It holds four things: the detailed intake, the privilege-formation requirements, the sources checklist and the log templates. The `investigation-open` skill points there and says to load the reference skill "before doing substantive work." Its numbered instructions have Claude load `internal-investigation` and run Mode 1 (Open) after loading the plugin's configuration file.